Resending a request unchanged is the right response when the Compliance API is too busy to serve a page of a very large local session transcript. Leave `page` as it was, or omitted if it was omitted, and pause before each attempt for the `retry-after` seconds; if that header is missing, double the delay from 1 second to a 60-second cap. Persistent failures over several runs go to your Anthropic representative with the `request-id` header value. This procedure covers the 429 coded `transcript_read_server_busy`.